An in-house lawyer at a hotel group asks Claude for a meeting write-up and is never asked which file or project it belongs to. A friend using the same tool says he gets that question.

The difference comes from a setting that the board-minutes skill in Anthropic's corporate-legal plugin checks. The skill tells Claude to look at `## Matter workspaces` in the practice-level CLAUDE.md. If `Enabled` is `✗`, the default for in-house users, skills use practice-level context only and the matter machinery is invisible.

When matter workspaces are enabled and no matter is active, Claude is told to ask: "Which matter is this for? Run `/corporate-legal:matter-workspace switch <slug>` or say `practice-level`." The friend can answer either by switching to a matter with that command or by saying `practice-level`.